`mcp.fetch_http_status` holds the HTTP status of the last response the Claude for M365 add-in received while reading the list of the user's Claude account connectors. It is an attribute of `agent.query`, the per-turn root span sent to a custom OpenTelemetry collector. It can be 200 even when `mcp.fetch_status`, which reports how the read ended, is `error` or `timeout`; that 200 comes from an earlier page of the list or from a response the add-in could not read. The attribute is absent when the status is `not_attempted` or `no_auth`, and when no response arrived.